A pest control company's dispatch agent has a custom tool named `ant__lookup`. When the developer updates the agent to allow parallel background jobs, the request returns a 400 error.

The name is the cause. Claude Managed Agents (beta) reserves the `ant__` prefix for tool names. If an agent already has a custom tool starting with it, an update fails with a 400 error until `tools` is sent without that name. The fix is to rename or remove the tool in the same update that turns on dynamic workflows, the `workflows` setting under `multiagent_20261001` that lets an agent run many agents through a program. That type isn't available on Amazon Bedrock.

Session creation checks names too. A new session is refused with a 400 error if its agent has such a tool, or if any agent in `subagents.predefined_agents` or `workflows.predefined_agents` does.